Sixty messages per second is the maximum rate for custom signaling in the Zoom Video SDK for Windows. Within that cap, an app can target a single participant with `sendCommand(user, command)` or reach everyone with `sendCommandToAll(command)`; each call reports its result as `ZoomVideoSDKErrors`. The interface that carries both methods and the rate limit, as documented in the Windows API reference of the Zoom plugin, is `IZoomVideoSDKCmdChannel`.